**Side chat in the Claude Desktop Code tab**

A side chat is a place to ask Claude a question about your Claude Code session without derailing it. Available in the Code tab of Claude Desktop, it can read everything in the main thread up to that point. Claude's answers there aren't added to the main conversation automatically. Good uses include understanding a piece of code, checking an assumption, and exploring an idea.